**A few minutes' wait as the fix for an Azure CMEK failure**

Timing alone can explain one kind of failed key check. An administrator assigns Anthropic's role for an Azure Key Vault key, immediately tests that customer-managed encryption key (CMEK), and the Claude Console reports **Connection failed**. Pausing for a few minutes before retrying is the right response when the assignment is that recent. The cause is known as "role assignment not yet in effect," one of the reasons CMEK verification fails on Azure Key Vault.